To prove that her saved database copies work, an engineer at a furniture-assembly help desk has been unlocking each one to a plain file and then loading it by hand. Staging runs self-hosted Claude Managed Agents on Docker Compose and production runs it on Kubernetes, so she wants one pattern for both.

The backup test has the same shape on each platform. The `age` encryption tool (version 1.4.0 or later) decrypts the backup, and its output is piped into `pg_restore` with `--no-owner --exit-on-error`. The decrypting half is identical:

```bash
age -d -i cma-backup.agekey cma_server-<old-version>.dump.age
```

Both file names are placeholders. Replace `cma_server-<old-version>.dump.age` with the backup's path and `cma-backup.agekey` with the path of its backup key. The load goes into a second database, `<database>_restored`, on which no server may be started. On Docker Compose, `pg_restore` runs inside the `postgres` container.